Extra reasoning after a user speaks is the main reason a multi-turn coding session can cost more tokens than a job handed over once and left to run. This tendency belongs to Claude Opus 4.8, which uses more tokens as an interactive, synchronous coding agent than as an autonomous, asynchronous one with one user turn. The trade runs both ways. Long sessions can become more coherent across their length, follow instructions better, and show stronger coding, while the token count rises along with those gains.